**Delete source for a marketplace with one plugin**

**Delete source**, or the equivalent delete option in a marketplace's menu under **Marketplaces** in Claude **Organization settings**, is how a Team or Enterprise Owner purges a repository-synced plugin that is the only one in its marketplace. In that case, taking the plugin's entry out of `marketplace.json` deletes nothing. After the delete, which is permanent for every member, the Owner connects the fixed repository and sets availability again.